Check a thread's state before trying to stop it in Claude Managed Agents (beta). Naming a terminated thread gets you a 400 error, while a child already idle with `budget_reached` or `end_turn` is left unchanged. A subagent's thread blocked on `requires_action` goes straight to a new `session.thread_status_idle` with `stop_reason: end_turn`, with no model sampling, and its pending tool calls all receive the error "Tool execution was interrupted before completion. Please retry." All three cases describe the `user.interrupt` event.